**Short remarks show up, longer ones don't: reading Claude Sonnet 5.5 output**

A developer may notice brief comments from Claude Sonnet 5.5 between tool calls while its fuller accounts of findings and next steps seem to be missing. The two kinds travel in different content blocks. Brief comments stay `text`. Anything longer than a sentence or two is returned in another block type, one that holds no text while `thinking.display` is at its default. That type is the progress-update `thinking` block.